A contract manager closed the Claude pane mid-edit, came back after lunch, and found Word still tracking every keystroke. Claude for Word had turned Track Changes on to apply a batch of suggestions and marked the document with an identifier named `claude.trackingSwitchedOn`. If the pane closes first, or Word does not turn Track Changes off, that value stays until the pane next opens in the document with write access, at which point the add-in removes it.

Switching Track Changes off as well requires all three conditions: the pane runs in the same browser profile, the document is at the same path or URL, and the batch started less than 10 minutes earlier. An hour had passed in his case, so the add-in leaves tracking on.